**Q: Our team has a style guide and a launch checklist that changes fairly often. If we have Claude use them in Slack, do we need to re-share the checklist after each edit?**

No re-sharing is needed by default. With Claude Tag, the feature that adds Claude to a channel in a team workspace like Slack, you can direct Claude to documents such as style guides and checklists for it to cross-reference. If you update the checklist later, Claude stays up to date by default. So point Claude to your style guide and launch checklist, and keep editing the checklist as your process changes. Claude Tag is available for Team and Enterprise accounts.